Because the list of Leads is written into the charter, appointing a new Lead changes the charter, so Core Maintainers have to ratify the appointment as a charter amendment. This is how the MCP (Model Context Protocol) Governance Working Group finalizes its Leads. Before ratification, the group picks the person through the standard decision-making process, trying lazy consensus and turning to a formal vote if lazy consensus does not settle it.